Product policy and the Probe SDK diagnostics configuration together determine the values of two Zoom Probe SDK settings. That attribution comes from the Zoom plugin in the partner-built folder of anthropics/knowledge-work-plugins, whose environment variables hub lists common `.env` keys with their typical products and origins. The two variables set this way are `PROBE_DOMAIN` and `PROBE_CONNECT_TIMEOUT_MS`.